Server relay with Socket.io is the first state synchronization pattern in the Zoom plugin's Collaborate mode guide, which calls it best for Zoom Apps with a backend. The server acts as the source of truth. In the example, the frontend joins a room by emitting `join-room` with the meeting UUID as `roomId`, sends changes as `state-update` events carrying `{ key, value }`, and applies incoming changes in a `socket.on('state-update', ...)` handler.

```javascript
const socket = io('https://your-server.com');
const meetingUUID = await zoomSdk.getMeetingUUID();

socket.emit('join-room', { roomId: meetingUUID.meetingUUID });

function updateState(key, value) {
  socket.emit('state-update', { key, value });
}

socket.on('state-update', ({ key, value }) => {
  applyStateChange(key, value);
});
```